**Can I forward Anthropic's EFS customer key instructions to my customer as is?**

Not unedited. For Enterprise Frontier Safeguards (EFS) on Claude Platform, Anthropic provides a template of key setup instructions that a platform sends to a customer who will hold their own encryption key. It needs three edits first:

1. Swap every `<ORGANIZATION_UUID>` for the ID of the organization that carries your customers' traffic.
2. Swap every `<USER_PROFILE_ID>` for that customer's user profile ID.
3. Add where the customer should send the key details.

Each placeholder appears more than once, in the list of IDs near the top and again in the AWS KMS key policy block, so replace all occurrences. The two IDs are what tie the key to the customer's account with your company.